Checks and money orders are traditional paper methods of payment, and one Claude marketplace listing introduces an electronic alternative to them. That alternative, in the listing's words, is "a global online payments system that supports online money transfers." The system being described is PayPal, and the description appears on the marketplace page for the PayPal connector, which can be added to Claude.